The finance lead at a twelve-person marketing agency was building next year's software budget and needed a per-head figure for giving everyone ordinary access to Claude. The number depends on how the agency pays. Under the Claude Team plan pricing that Anthropic announced on January 28, 2026, a standard seat costs $20 per month with the annual discount, or $25 per month when billed monthly. For twelve people, that works out to $240 per month on annual terms or $300 per month on monthly billing. A standard seat is the basic Team seat; it includes more usage than Anthropic's Pro plan and comes with Claude Code. Staff who need much heavier usage would go on premium seats instead, which cost more and include five times the standard seat's usage.